**`~/.claude/` and `~/.claude.json` on a Claude Desktop SSH host**

`~/.claude/` and `~/.claude.json` store Claude Code's own data on the host of a Claude Desktop SSH remote session, and that data includes session transcripts. Both paths are in the SSH user's home directory. They aren't the only places that can change there: Claude Code and the programs that it starts, such as MCP servers, can write to other locations in the home directory as well.